With a client demo an hour away, mobile developer Andre can't get Claude Code to finish a screen layout because the service keeps reporting that it is too busy. Hammering Enter hasn't helped.

His error is `API Error: Repeated 529 Overloaded errors`, which appears when the API is temporarily at capacity across all users and Claude Code has already retried several times. He has three options. He can check status.claude.com, or the provider status page named in the message, for capacity notices. He can try again in a few minutes. Or he can keep working by changing models in Claude Code:

```text
/model
```

Switching helps because capacity is tracked per model, so the pressure on the one he was using is counted separately from the others. Given his deadline, Andre runs the command and selects a different model.